**Why easy work should not come first**

Starting a research project with its easy tasks leaves the risky assumptions untested, and those risk points do not go away in the meantime. The recommended course is to head directly for the critical experiment, the one that shows whether to continue, change direction or stop. Anthropic's Bio-Research plugin states this in its risk assessment skill as the key principle of Phase 6, Go/No-Go Experiment Design.